**The 500-line guideline for Claude Code skills**

Fewer than 500 lines is the size to aim for when writing the main file of a Claude Code skill. When the instructions grow toward that length because they include API specifications, long reference docs or example collections, the advice is to split that detail out into separate supporting files within the skill's directory. The file that this guideline applies to is `SKILL.md`.